A program analyst at a transportation agency starts each week by copying meeting invites, email threads and spreadsheet excerpts into a chat window so that Claude can draft a status update. The copying takes longer than the drafting.

In Claude for Government, the Microsoft 365 connector removes that step. It lets Claude Desktop read and search the agency's Outlook mail, calendar, and OneDrive and SharePoint files, and it lets Claude read Teams chats. The analyst signs in with her own Microsoft account and asks Claude to find the material itself.

If she also wants the finished update sent or posted, that depends on the write permissions her administrator chooses. With those selected, the connector can send mail, change calendar events, create or replace files, and post in Teams. An organization owner or tenant administrator sets the connector up on the **Microsoft 365** card of the Config page.